Lucía, a financial analyst, finds that Claude no longer creates files and her Skills are gone. Her Claude Enterprise organization has moved from the chat-only HIPAA configuration to the unified HIPAA configuration, which switches many settings off, including ones that chat shares. An Owner restores them in Organization settings:

- Code execution and file creation: Capabilities > Code execution
- Skills, skill creation and skill sharing: Plugins & skills > Policy
- Cowork (local mode): Cowork
- The Code tab in Claude Desktop: Claude Code > Desktop
- Dynamic workflows: Capabilities > Dynamic workflows
- Organization-distributed plugins: Plugins, distributing each one again
- Claude in Chrome: Claude in Chrome
- "Automatically approve" mode, and "Always allow" for connector tools that make changes: Capabilities > Tool approvals

Turning a feature on doesn't change whether the Business Associate Agreement with Anthropic covers it.